**Q: Planning our EFS application. Legal needs two weeks to collect registration details, and we run separate Claude orgs for staging and production. In what order should things happen?**

Request the link last. A vendor's link to the Verification Portal, Anthropic's site for applying to programs, lasts only about an hour, so one issued today won't survive the wait for Legal.

1. Collect your company's details.
2. Decide which of your Claude organizations applies. Make this choice before opening the link.
3. Ask the vendor for a new link when you're ready.
4. Open it, sign in to the chosen organization, and apply.

Staging and production don't need separate filings: submit one application for Enterprise Frontier Safeguards (EFS, in beta) on behalf of the whole company.